**`accepted_risk` and `control_failed` in Security posture both sound like "we didn't do it." Why two values?**

Both do say that the control is missing, and they differ in whether the organization accepts the risk. A Security posture attestation in claude.ai, a person's recorded statement about a control, takes one of three values:

- `completed` (Completed): the control is in place.
- `accepted_risk` (Accepted risk): the control is not in place, and the organization accepts the risk.
- `control_failed` (Failed): the control is not in place.

The difference carries into the control's result. On an automatic or manual control, an `accepted_risk` attestation in effect counts as `passed`, while `control_failed` gives `failed`. Note the spelling when you process Compliance API data: the attestation value is `control_failed`, and the result value is `failed`.